Two developers at an escape room franchise are adding hint generation. One works on the TypeScript booking site, the other on the C# game-master console, and both ask what to install so that Claude calls run through AWS.

For both languages, support for Claude in Amazon Bedrock (the Messages API on the `bedrock-mantle` endpoint) ships as a package of its own. The TypeScript package is `@anthropic-ai/bedrock-sdk`, which exports `AnthropicBedrockMantle`:

```bash
npm install @anthropic-ai/bedrock-sdk
```

```typescript
import { AnthropicBedrockMantle } from "@anthropic-ai/bedrock-sdk";
```

The C# package is `Anthropic.Bedrock`:

```bash
dotnet add package Anthropic.Bedrock
```

```csharp
using Anthropic.Bedrock;
using Anthropic.Models.Messages;

var client = new AnthropicBedrockMantleClient(new() { AwsRegion = "us-east-1" });
```

The C# file needs two `using` lines, one for `Anthropic.Bedrock` and one for `Anthropic.Models.Messages`, before it creates the client and builds messages.